**A morning summary of Slack and pull request activity**

Someone who wants to know each weekday morning what needs action across their Slack channels and GitHub pull requests can have an agent read both and post one short brief to Slack. The agent filters for what the reader would act on that day. Anthropic publishes a working example of this under the name Daily brief, found at `managed-agents/daily-brief` in the `anthropics/claude-quickstarts` repository on GitHub.